**Reading or replacing the IP allowlist from Ruby**

An administrator scripting in Ruby who needs to read the IP allowlist, or replace it, is relying on support that shipped on 2026-12-09. The same date applies to the repositories and plugins endpoints for Claude Tag Bundles, and to three Admin API resources: Connectors, Connector Requests and Connector Request Blocks. Version 2.19.0 of the Anthropic Ruby SDK (anthropic-sdk-ruby) is the release that introduced them.